`POST /sessions/{session_id}/messages` is the endpoint for sending a user message to the hosted research agent in Anthropic's claude-cookbooks repository (`claude_agent_sdk/hosting/`). The request body carries the message in a `prompt` field, and the response is a 200 `text/event-stream`. If the named session exists it is resumed; otherwise it is created. The stream holds only the events of the new turn, with no history.

```
POST /sessions/{session_id}/messages
     Body: {"prompt": "<user message>"}
     → 200 text/event-stream
```